**I only built mouse tools and never explicitly enabled them. Surely they stay inactive, or at least wait for a human, until I opt in?**

They're live already. Each computer tool your driver implements is on by default in the beta computer toolset of the Python and TypeScript SDKs. The SDK also has no approval step of its own. Its behavior comes down to two cases:

- You pass a `confirm` callable (your approve-or-refuse function): every call it approves gets run.
- You pass none: every call gets run, including each click.

A mouse-only driver without `confirm` therefore clicks with nobody consulted. If a person should sign off, your `confirm` has to do the asking. Drivers that implement `type`, `key`, or `hold_key` can't be constructed without `confirm` unless `configs` turns those tools off.